**Q: What happens with Slack guests if my Terraform config drops `guest_policy`?**

That depends on what the workspace stores. In the Anthropic Terraform provider's `anthropic_beta_claude_tag_slack_workspace` resource, `guest_policy` sets what Claude does in a channel while a Slack guest is in it. Leaving it out of `settings` clears the stored value, and the workspace inherits the setting instead.

When the stored policy is `restrict`, clearing it can let Claude answer in the workspace's channels while a Slack guest is in them. On a first apply the plan does not list this clearing, and the old value cannot be restored. To keep the restriction, import the workspace, run a plan to see what is stored, and add the stored `guest_policy` to `settings`.